**There are plenty of AI coding tools already. What did Augment Code's founders think was missing?**

Expertise in the customer's own software. Scott Dietzen, co-founder at Augment Code, stated the goal in Anthropic's case study on the company: “Building an AI that’s a novice with your software isn’t valuable.” He continued, “We wanted to create an AI that becomes an expert in your codebase.” The case study frames this as a different approach from current AI coding tools, whose limitations, it says, might explain their modest adoption among expert developers. Augment pursues that goal with tools that use Claude on Google Cloud and serve teams working on enterprise systems like networking platforms, databases and storage infrastructure.